**MCP Inspector CLI: what does `--tool-arg` do with a key that isn't in the schema? And can I send an empty value?**

For a key that the tool's input schema doesn't declare, the CLI tries to parse the value as JSON. If parsing succeeds, the parsed value is sent; if it fails, the value goes out as plain text. A property with a union type is handled the same way.

An empty value is written `key=`, with nothing after the equals sign. The MCP Inspector CLI sends it as the empty string `""` when the property is a string or is undeclared. For a typed non-string property, such as a number or boolean, `key=` is a usage error.